**Q: Is there a way to work with my Kick books from inside Claude?**

Yes. Kick has a plugin in the Claude marketplace on claude.com, at claude.com/marketplace/plugins/kick-co, and the page carries an "Add to Claude" link. Kick is an accounting ledger, and the listing sums up the plugin's purpose in one line: "Search, categorize, edit, and report in Kick." Those four verbs cover finding records, sorting them into categories, making changes and producing reports. The page also names the individual tools that come with the plugin, among them `transactions_query`, `transactions_act` and `reports_query`.